# How to Prepare a Python Service for Claude Managed Agents Webhooks

A webhook in Claude Managed Agents is an HTTPS notification sent when a major state change occurs, such as a session (a long-running agent interaction) going idle. These steps cover what to settle before the first delivery arrives.

**1. Pick a platform.** Webhooks come through the Managed Agents API, which is offered on the Claude API and on Claude Platform on AWS. The status is beta on both, and both cover all models.

**2. Pick a model without looking for a non-beta one.** Whether the agent runs `claude-opus-5-6` or `claude-haiku-4-5-20251001`, webhooks are a beta feature. No model has them at general availability.

**3. Record the beta header.** The required value is `managed-agents-2026-04-01`. A beta header is how the Claude API opens up experimental features and new model capabilities ahead of their arrival in the standard API.

**4. Register the endpoint.** On the Webhooks page of the Claude Console, select the workspace, enter an HTTPS URL on port 443 with a publicly resolvable hostname, and choose the event types. Save the `whsec_`-prefixed signing secret, which is shown only once, as `ANTHROPIC_WEBHOOK_SIGNING_KEY`.

**5. Verify each delivery.** The Python SDK keeps the `unwrap()` helper under `client.beta`:

```python
from flask import Flask, request
import anthropic
import standardwebhooks  # pip install "anthropic[webhooks]"

client = anthropic.Anthropic()  # reads ANTHROPIC_WEBHOOK_SIGNING_KEY from env
app = Flask(__name__)


@app.route("/webhook", methods=["POST"])
def webhook():
    try:
        event = client.beta.webhooks.unwrap(
            request.get_data(as_text=True),
            headers=dict(request.headers),
        )
    except standardwebhooks.WebhookVerificationError:
        return "invalid signature", 400

    if event.data.type == "session.status_idled":
        print("session idled:", event.data.id)

    return "", 200
```

The helper raises an error when the signature is invalid or the payload is more than 5 minutes old.